Every request from a veterinary clinic's scheduling app carries the same three pages of pasted guidance on how discharge summaries should look, and a helper script lives in a separate service. The developer wants to hand Claude that know-how as one reusable package.

Agent Skills on the Claude API fit this need. A Skill is an organized folder of instructions, scripts, and resources that extends what Claude can do. The API offers two routes. Pre-built Skills, which Anthropic maintains, cover `pptx`, `xlsx`, `docx`, and `pdf`. Custom Skills are ones a developer creates, uploads, and manages through the Skills API.

The clinic's guidance and script would become a custom Skill. The app then names it in the `container` parameter of a Messages API request and includes the code execution tool in `tools`, which every Skill requires.